## Inbound and Outbound in Zoom Rivet: A Comparison

An app built on Zoom Rivet both receives events and makes API calls. The rivet-sdk skill in the partner-built Zoom plugin, kept in the `anthropics/knowledge-work-plugins` repository, describes such an app as a Node.js/TypeScript program that handles OAuth install and token exchange with its Zoom Marketplace app configuration. Its module clients, such as `ChatbotClient`, expose a separate surface for each direction of traffic.

| | Inbound events | Outbound API calls |
|---|---|---|
| Surface | `webEventConsumer` | `client.endpoints.*` |
| Traffic | Webhooks arriving as `POST /zoom/events` | REST wrappers calling the Zoom APIs |
| App code | Callback handlers | Calls through the wrappers |

**Inbound.** Event-driven actions run through callback handlers, functions that the app registers in advance. The generic registration takes an event name and a handler:

```js
webEventConsumer.event("event_name", handler)
```

Where available, shortcuts offer an alternative, including `onSlashCommand`, `onButtonClick` and `onChannelMessagePosted`. The inbound side also involves setup outside the code, in the Zoom Marketplace event subscriptions. There the endpoint URL must target each module's receiver port, meaning the port on which that module accepts webhooks, and the endpoint path should include `/zoom/events`.

**Outbound.** When the running app needs something from Zoom, it makes the API call through `client.endpoints.*`, the typed wrappers around Zoom's REST endpoints.